PR Review Toolkit, a plugin of six review agents in Anthropic's `claude-plugins-official` repository, lists four agents to run before a pull request (PR) is created. Its README recommends pr-test-analyzer for a test coverage check, comment-analyzer if comments were added or modified, type-design-analyzer if types were added or modified, and code-reviewer as a final sweep. Two of the four, comment-analyzer and type-design-analyzer, are conditional on what the change contains.